Lena is a marketing consultant who uses Claude with two organizations, her own agency and a client. During a Claude Academy course she tries to ask Claude a question and gets this message instead: "Claude in Academy is off for your organization." That surprises her, because her agency's owner said last week that it was switched on.

The message refers to an organization setting on Team and Enterprise plans that controls whether users can use Claude while learning in Claude Academy. Anyone who uses Claude with more than one organization should check that they're signed in to the right one, and Lena may well be in the client's. If she is already in the intended organization, the fix is to ask an owner of that organization to turn the setting on.